During a code review, Hana notices that a junior colleague's request to look up their company's Anthropic organization has no version header, while a similar script in another repository sends one. The colleague asks whether his request is broken, and what value he should send if he adds the header.

The request targets the Claude API's Get Current Organization endpoint, `GET /v1/organizations/me`, found in the beta section of the API reference. For this endpoint the `anthropic-version` header is an optional string, so it is accepted but not required. The reference example does include it, with the value `2026-10-21`:

```bash
curl https://api.anthropic.com/v1/organizations/me \
    -H 'anthropic-version: 2026-10-21' \
    -H "Authorization: Bearer $ANTHROPIC_API_KEY"
```

Hana tells him that leaving the header out is allowed here, and that adding `anthropic-version: 2026-10-21` makes his request match the reference example.